**Two renewal log messages that send you to setup**

`run init first` and `setup did not finish the change to a new CA` both mean that setup has to run before a Claude Enterprise MCP tunnel's certificate renewal is tried again. Which run depends on who created the certificate authority (CA). For a CA made by the setup component, run setup with a new token. For your own CA, run setup again with no token. The retried renewal skips if setup issued a new certificate.